**Q: Got EUNKNOWN starting a Claude Code background session on Windows. Do I retry or call IT?**

That depends on whether npm was updating Claude Code at the time. On an npm installation, an `EUNKNOWN` that shows up while this command is replacing the binary is temporary:

```sh
npm install -g @anthropic-ai/claude-code
```

Let the install complete, start the background session again, and the error clears.

If you are on Claude Code v2.1.212 or later and no npm install is in progress, contact your Windows administrator. Ask whether a software restriction policy, such as Group Policy or AppLocker, is blocking the Claude Code executable.